**Q: Added `browser_toolset_20260801` to my Claude API request. So Anthropic spins up a browser in the cloud and I just read the final result, correct?**

No, the browser is on your side. With the browser use tool, your application drives a browser that it controls. Claude calls member tools such as `read_page`, `find`, `form_input` and `get_page_text`, along with clicks and typing. Your application handles those calls in its browser and returns screenshots or page state to Claude. Declaring the toolset is therefore only part of the setup, and you also need the code that operates the browser and sends results back. The code execution tool is different: it runs server-side and leaves no client-side sandbox to manage.